Before a script can roll back an organization-owned Plugin in a Claude Enterprise organization, it needs a credential that the Plugins API accepts for changing the served version. The key is sent as a bearer token, for example `-H "Authorization: Bearer $ANTHROPIC_API_KEY"` in curl. For the Update Plugin endpoint, `POST /v1/organizations/plugins/{plugin_id}`, that key is an Admin API key carrying the `write:plugins` scope.